**Why a streamed tool call can pause between events**

Gaps can appear between events while a tool call streams from the Claude API. The evaluation in the Claude Cookbook guide to retrieval augmented generation (RAG), dated July 2, 2024, gave the cause: the model produces the tool's `input` one complete key-value pair at a time. That `input` arrives as pieces of a JSON string, unlike streamed prose, which comes as plain text updates called text deltas. The events that deliver the partial JSON are tool_use deltas.